Template statement (2) is the second compliance wording offered by the clinical-trial-protocol skill in Anthropic's anthropics/healthcare repository. It says the trial will be conducted in accordance with International Conference on Harmonisation Good Clinical Practice (ICH GCP), applicable US Code of Federal Regulations (CFR), and the Terms and Conditions of Award of a National Institutes of Health (NIH) Institute or Center (IC), which is left as a placeholder to be specified. It also states that all personnel involved in conducting the study have completed Human Subjects Protection and ICH GCP Training.